During a stock count, a bicycle-parts wholesaler wants its reorder-suggestion agent job put on hold, then resumed afterward. The developer's first idea is to send an ordinary edit to the job, on the theory that permission to edit covers holding and resuming.

For deployments on Claude Models on Google Cloud (Anthropic managed), there are three distinct routes, each with its own IAM permission:

| Goal | Route | Permission |
| --- | --- | --- |
| Hold | `POST /v1/deployments/{deployment_id}/pause` | `deployments.pause` |
| Resume | `POST /v1/deployments/{deployment_id}/unpause` | `deployments.unpause` |
| Edit | `POST /v1/deployments/{deployment_id}` | `deployments.update` |

`deployments.update` authorizes its one route and neither of the others. The developer calls `pause` before the count and `unpause` after it. A caller with `roles/claude.user` or `roles/claude.admin` has all three permissions, while `roles/claude.viewer` has none and receives HTTP 403.